The history-editing check is the first review item when migrating from Claude Fable 5.1 to Claude Fable 5.2, and it targets applications whose own code builds the `messages` array. Such code should go through the test in the prefix check section of the Claude Fable 5.2 and Claude Mythos 5.2 migration guide, which reveals whether it alters earlier turns. The prefix check is the API's test of whether `system`, `tools` or earlier messages changed before a thinking block; on Claude Fable 5.2, failing it returns a 400 error.